**Q: Can I give one Claude Tag domain entry a higher priority through the API so it gets evaluated earlier?**

No. The Claude Tag API (beta, Claude Enterprise only) can't set a priority on a domain entry. In an environment that Anthropic hosts, Agent Proxy, which checks requests against domain entries, normally goes by level: Bundles attached to the Slack channel, then the channel's workspace, then your Slack defaults, then wider levels such as the organization. An entry can have its own priority, and that priority moves its place in this order of precedence. Such an entry is read-only: it returns `read_only: true`, the API doesn't show the priority, and an update or delete returns `400` with `domain_read_only`.